A cloud environment leaves you with nothing to host or operate in Claude Managed Agents (beta). Anthropic looks after the lifecycle of the sandbox, the isolated workspace where tools run. It also handles file and GitHub repository mounting and mounts memory stores at `/mnt/memory/`. Two decisions remain with the developer: which network rules to set on the environment, and which extra packages to install beyond the preinstalled ones.